Terminal-Bench 3 is a benchmark in which an agent works alone on one written task and tests check the result. In Anthropic's runs at `high` effort, Claude Opus 4.8 solved 15% of its tasks at $63 USD per solved task, and Claude Opus 5 solved 41% at $28 USD per solved task, a 56% saving. The result illustrates a rule for Claude upgrades: where older models mostly fail, the pass rate decides the saving.